**Managed agents on Claude Platform**

A managed agent is an agent loop, the repeated cycle of model calls and tool executions, that runs on Anthropic's infrastructure instead of the developer's own server. The developer describes the agent once, gives it an environment to work in, and starts a session. From there Anthropic runs the loop while the developer's app streams events back as the agent works. Managed agents are enabled by default for every Claude API account, so no special access is needed to begin.